After every single click and keystroke, a developer's agent for a radio station's desktop playlist editor captures the screen and attaches the picture to its reply. A turn with five actions produces five images, and she suspects most are unnecessary.

She is right. With the computer toolset (`computer_toolset_20260801`), the current form of computer use on the Claude API, only the results of the `screenshot` and `zoom` member tools need an image. For the other members, such as `left_click` and `type`, the text `OK` suffices.

The replies themselves can't be dropped or merged. Her application returns one `tool_result` per call, in the next `user` message, and every one of them echoes this field:

```json
"toolset_name": "computer"
```

A turn of `left_click`, `type` and `screenshot` therefore gets three results: `OK`, `OK` and an image.